For code-writing inside Claude Code, Convex provides a subagent called convex-expert. Alongside it, the same package supplies a monitor for runtime errors, MCP access, and bundled Convex skills. All of these arrive together in one install: the official Convex plugin for Claude Code, which appears in the Claude plugin marketplace.